**Decision guide: does this redirect URI edit need proof or a review?**

A redirect URI is the address that the browser returns to after someone signs in with Claude. Use these questions before editing the URIs of a live Sign in with Claude OAuth app (beta) in the Claude Console. A proven domain is one whose control you have shown with a DNS TXT record.

**1. Is a review in progress?** If so, stricter conditions come first. Every redirect URI change, even a deletion, requires the app's homepage to be on a proven domain. Each non-local URI that you add must be on one as well. URIs registered earlier don't have to be proven.

**2. Are you only removing or reordering URIs?** Outside a review, nothing needs proof, and the edit doesn't start a review.

**3. Does the new URI point at `localhost`, `127.0.0.1`, or `[::1]`?** These local addresses get the same treatment as a removal: no review, and no proof unless question 1 applies.

**4. Does the new URI fall under the same proven domain as the homepage or a registered redirect URI?** Then the app avoids a review. The new URI and the homepage must both be on a proven domain.

**5. Is it on any other domain?** The same two addresses need proof, and the addition sends the app to review. During that review, people can usually still sign in, but they see the homepage's hostname where the app's name and logo would be.

An organization that Anthropic invoices is an exception, because its changes need no review.